**`archived_at` on a session thread**

`archived_at` is a field of the `BetaManagedAgentsSessionThread` object, which represents an execution thread within a Managed Agents session in the Claude API's beta sessions endpoints. Its type is string or null, and the string uses date-time format. When set, it records the moment the thread was archived. A thread that is not archived shows:

```json
"archived_at": null
```